Upgrading from one consumer Claude plan to another does not bring zero data retention. A Free user who moves to Pro, Max, or Ultra remains on a consumer product, and switching between the web, desktop, or mobile apps, or over to Claude Code on that plan, makes no difference. Anthropic groups these four plans as Claude consumer products and lists them among the things that Legacy ZDR, its legacy zero data retention arrangement, does not cover.